An invoice can bill several items, each with its own description, quantity and unit price, alongside single values like the date. In Python, that shape is written as one Pydantic model for an item and a second model containing a `list[LineItem]` field. Claude Platform's structured outputs (schema-following responses) accept the nested schema when the outer class is given as `output_format` to `client.messages.parse`.

```python
import anthropic
from pydantic import BaseModel


class LineItem(BaseModel):
    description: str
    quantity: float
    unit_price: float


class Invoice(BaseModel):
    invoice_number: str
    date: str
    total_amount: float
    line_items: list[LineItem]
    customer_name: str


client = anthropic.Anthropic()
invoice_text = """
Invoice #12345
Date: 2024-01-15
Customer: Acme Corp
2 widgets at $150.00 each
1 setup fee at $200.00
Total: $500.00
"""

response = client.messages.parse(
    model="claude-opus-5-6",
    max_tokens=4096,
    output_format=Invoice,
    messages=[
        {"role": "user", "content": f"Extract invoice data from: {invoice_text}"}
    ],
)
```